Receipts from a farmers' market stall are categorized by a small synchronous script. After every Claude call it prints the unparsed body, saves it to disk, and then extracts the message. Once `anthropic` 1.x is installed, the print and save lines stop working as written while the last line is fine.

With the `anthropic` Python SDK 1.x, `.with_raw_response` on a sync client returns an `APIResponse`, where the body is read through methods in place of the 0.x `.text` and `.content` attributes. Two renames fix the script: `r.text` to `r.text()` and `r.content` to `r.read()`. The second is a different name, not just added parentheses. Synchronous `r.parse()` stays the same.

```python
r = client.messages.with_raw_response.create(...)
print(r.text())      # was r.text
body = r.read()      # was r.content
message = r.parse()  # unchanged
```